`retired_keys`, `retired_buckets` and `expires_at` take language-specific names in four Claude API SDKs. These fields of the beta data controls API show old keys and buckets for Enterprise Frontier Safeguards (EFS, beta) on Google Cloud's Agent Platform and the time until which each must be kept.

| Field | Java and PHP | C# and Go |
|---|---|---|
| `retired_keys` | `retiredKeys` | `RetiredKeys` |
| `retired_buckets` | `retiredBuckets` | `RetiredBuckets` |
| `expires_at` | `expiresAt` | `ExpiresAt` |